User text in a C# request to Claude Platform is wrapped in a `UserMessageParam`, whose `Content` property holds the prompt. That object goes in the `Messages` collection, next to `MaxTokens` and `Model`. The code here targets Claude Opus 5.6 over the Messages API.

```csharp
using Anthropic;
using Anthropic.Models.Messages;

var client = new AnthropicClient();
var message = await client.Messages.Create(new()
{
    Model = Model.ClaudeOpus5_6,
    MaxTokens = 1024,
    Messages = [new UserMessageParam { Content = "Draft a welcome email" }]
});
Console.WriteLine(message);
```

These types belong to the Anthropic C# SDK, a NuGet package obtained with `dotnet add package Anthropic`.